**Q: My understanding is that `RegisterKey`, `ListKeys` and `GetKey` are all I need to attach our own encryption key to an Enterprise Frontier Safeguards workspace on Claude Platform on AWS. Correct?**

One piece is missing. Attaching a customer-managed key, meaning your own key in AWS KMS, also requires that your IAM principal hold the KMS permissions for that particular key. Those are needed on top of the `aws-external-anthropic` actions and the two STS actions, `sts:GetWebIdentityToken` and `sts:TagGetWebIdentityToken`.

This only applies if you bring a key. It's optional in Enterprise Frontier Safeguards (beta), and a workspace without one uses an Anthropic-managed key. Decide carefully, because attaching a key is permanent and turns off some features.